For work such as tying out net asset value (NAV), reconciling a general ledger, tracing breaks, preparing accruals and roll-forwards, or writing variance commentary, Claude can be extended with a purpose-built plugin. In Anthropic's open-source financial services set, these tasks fall to the fund administration add-on. Add it once the financial analysis core plugin is in place, since the add-ons draw on the core plugin's shared tools and connectors.